# Worked Example: A Developer's Path with the Explanatory Output Style Plugin

Consider a developer who uses Claude Code and installs Anthropic's Explanatory Output Style plugin in order to learn about a project while working on it.

**First session.** The developer configures nothing further. Once installed, the plugin activates automatically at the start of this session and of every later one.

**What the plugin asks for.** The insights that it requests from Claude concentrate on this project: implementation choices specific to the codebase, the conventions and patterns in its code, and trade-offs and design decisions. Details of the codebase are the focus rather than general programming concepts.

**Why not CLAUDE.md?** The developer wonders how the plugin relates to CLAUDE.md. The plugin relies on a SessionStart hook, which injects instructions when a session begins. Its README calls this pattern roughly equivalent to CLAUDE.md, while adding that the hook pattern is more flexible and allows distribution through plugins.

**Personalizing.** Later the developer wants a tailored version. The README's route for updating the plugin is to create a local copy and personalize that. Following its hint, the developer asks Claude to read https://docs.claude.com/en/docs/claude-code/plugins.md and set the copy up.

**Stopping.** When the explanations are no longer wanted, two choices remain. Disabling the plugin leaves its code installed on the device, and uninstalling it takes the code off the device.